**Q: Listener file in the email-agent demo: where does it go, what does it export?**

The example in the UI State and Components Specification for the email-agent demo (anthropics/claude-agent-sdk-demos) lives at `agent/custom_scripts/listeners/finance-email-tracker.ts`. A listener is a TypeScript script that responds to an event, and the file has two exports: a `config` of type `ListenerConfig` and an async `handler`. The types are imported from `'../types'`.

```typescript
import { ListenerConfig, ListenerContext, ListenerResult, Email } from '../types';

export const config: ListenerConfig = {
  id: "finance_email_tracker",
  name: "Finance Email Tracker",
  description: "Automatically tracks expenses and income from emails",
  enabled: true,
  event: "email_received"
};

export async function handler(
  email: Email,
  context: ListenerContext
): Promise<ListenerResult> {
  // process the email and return a result
}
```

The handler takes the email first and the context second, and resolves to a `ListenerResult`.